**Scoring Customers and Choosing a Tone in the invoice-chase Skill**

Anthropic's Small Business plugin, published in the anthropics/knowledge-work-plugins repository, includes a skill called invoice-chase that writes reminder emails for overdue invoices. The skill matches the tone of each reminder to the customer's payment history. Its scoring logic and tone guidelines are kept in a reference file named `tone-matching.md`.

The process begins with a score, which is a label summarizing how reliably a customer pays. It is calculated from QuickBooks payment history for the last 12 months, and scoring requires a minimum of 3 invoices. A customer with fewer than 3 is assigned `occasionally-late` by default.

There are three scores. A `good-payer` paid on time or early in ≥ 75% of invoices. An `occasionally-late` customer paid late in 25–50% of invoices, or has fewer than 3 invoices on record. A `repeat-late` customer paid late in > 50% of invoices. In these criteria, "on time" means that payment was received on or before the invoice due date.

Each score selects one tone for the email. The `good-payer` score calls for the Gentle tone, which is friendly, assumes the missed payment was an oversight, and opens with grace. The `occasionally-late` score calls for the Neutral tone, a professional and factual follow-up that passes no judgment. The `repeat-late` score calls for the Firm tone, which is direct and states a deadline, with no warmth and no accusation.

Taken together, the default score and the tone mapping mean that a customer with only one or two invoices on record receives a Neutral reminder.